**Does hitting Unlink in the Claude Console lock that person out of my app for good?**

It doesn't lock them out. Unlinking ends the sign-in connection, the lasting link between your app and the user's Claude account, but the user isn't blocked and can sign in with Claude again. Their `sub`, the claim in the ID token that identifies them, doesn't change either. The same is true whoever does the unlinking.

Because the `sub` is unchanged, you can use it to enforce a lockout yourself: add it to a block list in your own code and refuse that `sub` at sign-in. Signing in with Claude is a Beta Service whose behavior can change during the beta.